**Skipping the preparation before asking Claude for a Skill**

Time spent crafting a dedicated system prompt, or loading a "writing skills" skill that teaches authoring, is unnecessary when the goal is a draft Agent Skill. A direct message works, for example: "Create a Skill that captures this BigQuery analysis pattern we just used." Because the format and structure of Skills are handled natively by Claude models, the reply is well-formed `SKILL.md` content, complete with appropriate frontmatter and a body.